**Our MCP tunnel's CA certificate is due for replacement. Can we swap it without an outage?**

Yes. An MCP tunnel on Claude Platform (research preview) holds up to two active CA certificates, so the old and new ones can overlap. Follow this order:

1. Register the new certificate alongside the old one in the **Certificates** section of the tunnel's detail page in the Claude Console.
2. Redeploy your proxy, part of the tunnel stack in your network, with the new key pair.
3. Confirm that traffic is flowing.
4. Click **Revoke** on the old certificate's row.

Revoke last, because Anthropic verifies inner TLS to the proxy against the registered certificates, and a tunnel with no active one cannot accept connections. The revoked certificate stays visible in the list, marked with a **Revoked** badge.